Dmitri, a QA lead, got an odd finding from a bug sweep that Claude Code ran as a dynamic workflow, a script that orchestrates many subagents. He wants to see what the responsible agent was told and what it actually did.

He runs `/workflows`, drills into the phase and opens that agent's detail. The detail shows the agent's prompt, its recent tool calls and its result. Every call carries a state, for instance still running or failed, which helps him spot a broken step. If the agent maintains its own task list, that list appears as well, with a status for each task.

For more, he presses `Enter` to expand the detail. The prompt and result then appear in full, and each listed call reveals its input plus the start of its result. Another `Enter` collapses it.